Both `sessions->delete()` and `environments->delete()`, reached through `$client->beta` in the Claude PHP SDK, remove a Claude Managed Agents object identified by a single positional ID. The first takes a session's ID and deletes that session. The second takes the ID of an environment, the object sessions are created against, and carries a restriction: it works only if no sessions reference the environment.

```php
$client->beta->sessions->delete($session->id);

// Only if no sessions reference it
$client->beta->environments->delete($environment->id);
```